**The first module is built and its tests are there. Can I call it done, build the next few, and verify them all together later?**

Not by the rules of Anthropic's Code Modernization plugin. Its `modernize-status` command tells Claude never to call a built module done until two conditions are met: `verify` says PROVEN, and a person has signed it. A verdict of PARTLY PROVEN or NOT PROVEN falls short, and so does a PROVEN verdict with no signature. The command also tells Claude to put `verify` ahead of building the next module when it recommends a next step. Verification is run with `/code-modernization:modernize-verify`, which writes the verdicts to `VERIFICATION.md`.